**Q: I'm new to Anthropic's Compliance API. I tried to download an Artifact version and got a `503`. Should I give up on that version?**

Not on the first failure. A `503` from `GET /v1/compliance/apps/code/artifacts/{artifact_id}/versions/{version_id}` means the content can't be served right now. One example is a version whose upload is still in progress, and another is an upload that was abandoned.

Retry with backoff, which means waiting between attempts and lengthening the wait each time instead of repeating the request immediately. A `503` is different from a `404` on this endpoint, which covers cases such as an Artifact that doesn't exist or a version that is no longer kept.